The secrets vault at a print shop's online ordering team has one slot named "Claude key." Now the team is planning two services: one has Claude check uploaded flyers for typos, and the other reports on the organization's usage. One slot won't cover both.

Claude Platform has two kinds of API key. Each is a secret that you create and send with every request, and each is named for its main job:

| Key | Works with |
| --- | --- |
| Developer API key | APIs that call Claude, such as Messages, Files, and Managed Agents |
| Admin API key | APIs that manage and report on an organization, such as the Admin API and the Compliance API |

The flyer checker needs a Developer API key, and the usage report needs an Admin API key. An Admin API key can't call Claude. In the Claude Console, a Developer API key is labeled simply "API key."